**curl one-liner for fetching the current org from the Claude API?**

*Not sure where the key goes.*

Pass the API key as a Bearer token in the `Authorization` header. This request calls the Get Current Organization endpoint, `GET /v1/organizations/me`, reading the key from the `ANTHROPIC_API_KEY` environment variable:

```bash
curl https://api.anthropic.com/v1/organizations/me \
    -H 'anthropic-version: 2026-10-21' \
    -H "Authorization: Bearer $ANTHROPIC_API_KEY"
```

The first `-H` sets `anthropic-version`, an optional string header on this endpoint, to `2026-10-21`. The second supplies the key after the word `Bearer`. You get back the `id`, `name` and `type` of the organization that the key is associated with.